**Q: I'm new to evals. My script finished without errors and printed an overall score for my Claude app. Anything I should do before sharing it with the team?**

Yes, sanity-check the numbers first. An eval produces a row per test case, with metrics such as the grade, cost and latency. Go through the output and confirm two things about every metric on every row: that it is present, and that its value is plausible. A clean exit doesn't prove this, because a default value can hide an exception and a lookup can fail silently. Apply the check wherever a number will appear, whether in a chat message, a metrics file or an HTML report. If something looks off, stop and fix it before presenting the result or relying on it.